"It doesn't raise the bill, so it can't hurt," argues the developer of a chess-commentary generator about a tweak meant to speed up Claude API replies. The project has no test of commentary quality.

His reasoning mixes two things that `/claude-api latency-optimize` keeps apart. The label "adds no cost" describes dollars and says nothing about answers. Until the project's eval, a check of output quality, confirms it, no latency change is treated as free, safe or unable to alter what the model writes.

Since the chess project lacks an eval, the workflow limits its claims. The tweak is presented as a proposal. It can still be timed, but each timing carries the label "quality not checked", which tells the reader that the commentary itself was never tested after the change.